**Decision guide: where to get Claude Code usage data**

The right place to look up Claude Code usage depends on how the organization reaches Claude. Work through these cases before writing any reporting code.

**You use Claude Platform on AWS.** Open the **Usage** page in the Claude Console to view Claude Code usage. The Claude Code Analytics API, which returns daily aggregated Claude Code metrics, is available on the Claude API.

**You are a Claude Enterprise organization tracking claude.ai users.** Their Claude Code activity is reported by the Claude Enterprise Analytics API. That API takes an Analytics API key instead of an Admin API key.

**You are on the claude.ai Team plan.** The Claude Code Analytics API belongs to the Admin API, and the Admin API isn't available to Team plan organizations. If the company also has a Claude Console organization, it can use the Admin API with that organization.

**You have a Claude Console organization on the Claude API.** The remaining question is how much detail you need:

- The Analytics dashboard for Claude Code in the Claude Console provides a basic view.
- The Claude Code Analytics API provides more detail than that dashboard and can feed custom dashboards.
- The OpenTelemetry integration is the more complex route, and the Claude Code Analytics API spares you that complexity.

For example, an engineering lead with a Console organization who has outgrown the basic dashboard, and who doesn't want to set up OpenTelemetry, fits the Claude Code Analytics API.